**Five misconceptions about evals for Claude API agents**

An eval scores variants of an agent against fixed test cases, and a hillclimb is the repeated adjustment of a prompt or configuration to raise that score. These beliefs lead teams astray in both activities.

*"A 96% baseline means one more hillclimb will finish the job on quality."* With a baseline near 95% or above, a hillclimb mostly moves cost or latency. Those gains are useful, so the run can still go ahead, but the team should hear this before the first round.

*"Nothing can be done once scores reach the ceiling."* An eval in that state is called saturated, and the suggested remedy is to add harder items.

*"The agent searched on every case that needed a search, so its judgment is good."* An agent that searches on every input also scores perfectly on such a set. Only cases where searching is the wrong move can expose that behavior, so the set needs them.

*"Pasting the log line into the prompt makes a debugging case fairer."* Doing so hands over the investigation. A prompt that already contains the log line, the failing test's name or the file measures whether the agent can read a hint, when the aim was to see whether it can find one.

*"Bad generated cases can be cleaned up by hand."* When a pipeline produces the cases, a defect in its output points to a problem in the pipeline. Repairing the rows you happened to notice leaves others with the same bug, so adjust the generator and produce the cases again.